A veteran chart reviewer is told that software will now fill in registry fields for her cases. She is unwilling to sign off on a value when she can't see where it came from. Carta Healthcare's Lighthouse, a platform that uses Claude to turn patient records into data for clinical registries, is built with reviewers like her in mind. These specialists are called abstractors. According to Anthropic's April 8, 2026 article on Carta Healthcare, Lighthouse isn't a black box: for every data point that it extracts, abstractors see the supporting evidence and Claude's rationale. The reviewer can read both, validate the finding and exercise her clinical judgment rather than simply accept the output. The article says that building trust with abstractors came down to this transparency.